A rewrite in another technology needs evidence that behavior did not change. In the code-modernization plugin for Claude Code, that route starts with a user-approved plan and tests pinning the old behavior, continues with an idiomatic rewrite, and ends with a script comparing old and new runs on identical inputs; this is `modernize-transform <name> [module] [target-stack]`. A rebuild on a new architecture goes differently: a spec is mined from the existing code, an architecture is reviewed and approved, and services are then scaffolded with executable acceptance tests, which is the job of `modernize-reimagine <name> [target-vision]`.